A fundraising letter arrives at Helen's house from a charity she has never heard of. The appeal is moving, but she wants to understand what the group does before writing a check.

Pre-donation research is one use of the Benevity connector, which gives Claude access to Benevity's database of verified nonprofits on paid Claude plans. With the connector enabled, Helen fills in the charity's name and asks:

```
Tell me about the mission and programs of [organization name]
```

Benevity profiles include mission statements, program descriptions, and geographic focus. The connector supports research only, so if Helen decides to give, she donates by visiting the nonprofit's website directly.